**`input_transformations` can arrive in two stream events**

`input_transformations` lists the thinking blocks that the Claude API dropped or let through despite being invalid. It requires the beta header `thinking-binding-controls-2026-08-01` and a model that supports thinking. In a streamed response, the array is inside the `message` object of the `message_start` event. One exception applies: if a fallback happens mid-stream, the version that counts is the one in the final `message_delta` event.